Joining is the last step in resuming an interrupted Claude Messages API stream: the saved text, received before the interruption, is combined with the resumed text from the new request. The right join depends on where the interruption fell. Between two words, the texts need a space, so "appears as" and "a single" become "appears as a single". Inside a word, a space would split it, so "and distri" and "butes" are joined with nothing to give "and distributes".